**Does sharing a Claude plugin with named people work on a personal plan?**

*I have my own individual Claude account and built a plugin that a friend wants. When I select Share, I get an upgrade offer.*

Sharing a plugin with specific people needs a Team or Enterprise plan. On a personal plan, **Share** either offers an upgrade to a Team plan, as you saw, or doesn't appear at all. Even on those plans, **Share** reaches only members of your own organization. For someone on a personal plan or in another organization, the route is the plugin file: they add the `.plugin` file or a zip of the plugin with **Add > Upload plugin**, and it becomes a separate plugin on their account.